Seeing only the undecided requests for a directory connector, or only the requests of certain members, takes a query filter. Setting `status[]` to `pending` does the first; `approved` and `denied` are the other allowed values, and leaving the parameter out returns all statuses. Supplying up to 100 `user_`-prefixed user IDs in `actor_ids[]` does the second. Both parameters belong to List Connector Request Requesters in the Claude API's Connectors API, a beta for Claude Enterprise organizations that is unavailable when HIPAA readiness is enabled.